**Changing one field of an organization webhook endpoint**

To alter a single field on an existing organization webhook endpoint in the Claude API, a caller sends just that field and has no need to resend the rest, because the update changes only what the request contains. The method for this is `POST`, directed at the webhook endpoint's own path. Among the beta Organization endpoints the operation is named Update Organization Webhook Endpoint:

```
POST /v1/organizations/webhooks/{webhook_endpoint_id}
```